**Command + MCP Integration scenario**

Command + MCP Integration is the third integration scenario in the testing-strategies reference of the command-development skill (plugin-dev plugin). It applies to a Claude Code slash command that uses MCP tools and tests whether the MCP server is accessible. After invoking the command, the tester verifies that the server starts when it is a stdio server, that tool calls succeed, and that the results appear in the output.

```bash
> /mcp-command
# Verify:
# 1. MCP server starts (if stdio)
# 2. Tool calls succeed
# 3. Results included in output
```